Asked which system to trust for balances, Renee picks the institution that holds the accounts, but she still wants returns and drift from her portfolio software. In the `/pre-meeting` skill of Anthropic's Claude for Financial Advisors plugin, naming the custodian as book of record sends a second custodian read for the figures both systems share. The portfolio platform's read narrows to performance vs. benchmark, allocation vs. target and drift, and income and fees. It asks for no balances, holdings or household total, not even to reconcile against, and carries no alternative investment ("alts") fields. If that platform is also an alts platform, its alts go through a separate held-away alts read. Its drift already counts them, so their line says "not in AUM above" in place of "not in AUM/drift above".